After her company merged with a smaller retailer, an integration developer inherited data far outside Oracle: a PostgreSQL order database, files in an Amazon bucket, a Snowflake warehouse and a folder of spreadsheets from the accounts team. Her Spark work runs on Oracle AI Data Platform Workbench, and she assumed a plugin with Oracle in its name would ignore all of that. The Oracle AI Data Platform Workbench Spark Connectors plugin for Claude Code does list external systems alongside the Oracle ones. Its listing names PostgreSQL, MySQL/HeatWave, SQL Server, Snowflake, Azure ADLS Gen2, AWS S3, generic REST, custom JDBC and Excel. Her four inherited sources correspond to the PostgreSQL, AWS S3, Snowflake and Excel entries. For a system without its own entry, the list also includes generic REST and custom JDBC.